# The two arguments of a Claude Code mod test: `$` and `on`

Tests for a Claude Code mod, written with the `claude-code/testing` kit, run without a model, a store, or any tool. Whenever the mod expects an answer from Claude Code, the test provides one through a *stub*: a hook that replies in Claude Code's place. Every test function receives `$` for firing events and `on` for registering stubs.

## `$` plays the part of Claude Code

A hook also receives an object named `$`, the mods API, but the test's `$` is a different thing. Each of its methods fires the event that shares its name, passes it through the mod's hooks, and resolves to the result. This holds for `$.tool.call`, `$.command.run`, `$.prompt.submit`, `$.session.start`, and `$.turn.complete`. The `$.classic` methods, such as `$.classic.Stop`, fire a settings hook event.

Mods API calls are outside its reach. A test cannot fire `ui.close` directly; it has to make the mod issue the call, for example by pressing the button that closes the pane.

## `on` supplies the answers

To stub a mods API call, drop the `$.` from its name. The mod's `$.store.get` is answered by a stub named `store.get`, and `$.model.complete` by one named `model.complete`.

What the stub returns depends on what it stands in for:

```typescript
// Mods API call: wrap the answer in value
on('store.get', () => ({ value: 7 }))

// Claude Code event: return the event's own result
on('tool.call', () => ({ result: 'ok' }))
```

With the first stub, `$.store.get` resolves to `7` inside the mod. The second form applies to Claude Code's events, including `turn.step` and `tool.call`. Two calls are exceptions to the `value` wrapper: stubs for `$.session.send` and `$.prompt.fill` return their event's result as well.